**Pull request: run the evaluation script on the developer's `ant` login**

*What changes.* `run_eval.sh` now starts `eval_prompts.py`, which uses the Python SDK for the Claude API, with the credential from the developer's `ant` CLI profile (the login stored by `ant auth login`).

```sh
unset ANTHROPIC_API_KEY
set -a; eval "$(ant auth print-credentials --env)"; set +a
python eval_prompts.py
```

*Why `--env`.* `ant auth print-credentials` has three outputs. With `--access-token` it prints the bare token, which suits curl's `Authorization` header. With no flag it prints the complete credentials JSON. With `--env` it prints .env-format lines that set `ANTHROPIC_AUTH_TOKEN`, plus `ANTHROPIC_BASE_URL` when the profile has one. The SDK picks up `ANTHROPIC_AUTH_TOKEN`, so the Python file needs no edits.

*Why `set -a`.* The lines are bare `KEY=value` pairs without `export`. Evaluated alone, they would stay in the wrapper's shell and never reach Python. `set -a` exports them automatically, and `set +a` turns that behavior off again.

*Why the `unset` comes first.* When both variables are set, `ANTHROPIC_API_KEY` wins over `ANTHROPIC_AUTH_TOKEN`. Several of us export a key in our shell startup files, and the script would have used that key. Reviewers should note that `ant auth print-credentials --access-token` can't reveal this problem: it always reads the named or active profile, whether or not a key is exported.

*Known limit.* The token is short-lived and isn't auto-refreshed inside the variable. The evaluation is brief, so the wrapper fetches it once per run.